`param.Override` is a generic function in the Anthropic Go SDK that sends a custom value to the Claude API instead of a struct. The type parameter names the struct type being replaced, and the argument is the value that gets sent. Its general form is `param.Override[T](any)`. In the example, `anthropic.FooParams` is an illustrative type that would normally serialize as a JSON object:

```go
// Send a number instead of an object
custom := param.Override[anthropic.FooParams](12)
```